Reading his agent's logs, Ibrahim sees the same failure again and again: Claude writes one large loop that searches dozens of terms, and the sandbox stops it for running too long. He has been adding reminders to his prompt to keep scripts short.

The code execution tool on the Messages API has a version suited to this. `code_execution_20260521` uses a tool prompt that discloses the sandbox's per-cell wall-clock limit, the real time that one cell of code may run. Knowing the limit, Claude breaks long-running searches into shorter cells instead of writing one big loop that times out. The Claude Cookbook agentic search harness of June 25, 2026 uses this version while testing `claude-sonnet-5-5`.

Ibrahim declares it in his Python tools list:

```python
{"type": "code_execution_20260521", "name": "code_execution"}
```